Breakpoints on `system` and `tools` keep counting after a message thread's create request. A Claude message thread (Messages API beta, header `message-threads-2026-08-12`) stores the conversation on the server, and its continue requests must omit `system` and `tools`. Even so, any `cache_control` breakpoints the create request set there are counted again on every continue request, against the limit of 4 per request with `thread`. Two such breakpoints leave each continue request two more, including the top-level `cache_control` if you send one.